**Q: My worker thread needs to trigger Zoom Video SDK calls on Linux. I read that `g_idle_add()` is safe to call from another thread. Can I rely on that, and what does the code look like?**

You can. The Zoom plugin's Linux troubleshooting guide, in anthropics/knowledge-work-plugins, says that `g_idle_add()` is thread-safe and queues work onto the GLib main loop, whose thread is the only one allowed to make SDK calls. The background thread allocates a context struct and passes it to `g_idle_add`. The callback then makes the SDK calls, deletes the context and returns `G_SOURCE_REMOVE`:

```cpp
struct CallContext {
    IZoomVideoSDK* sdk;
    std::string data;
};

static gboolean executeOnMainThread(gpointer data) {
    auto* ctx = static_cast<CallContext*>(data);
    // Make SDK calls here — this runs on the GLib main thread
    delete ctx;
    return G_SOURCE_REMOVE;
}

// From a background thread:
auto* ctx = new CallContext{sdk_, someData};
g_idle_add(executeOnMainThread, ctx);
```